**Changing how the Claude Console looks**

Someone who would rather see the Claude Console in a dark or a light color scheme can make that change themselves after logging in to their Console account. The option that governs this is the Console's color mode. It is set under the heading Appearance, which is found at platform.claude.com/settings/general and offers a choice among three values named System, Light, and Dark.